A person under 18 cannot use the official registry of Model Context Protocol (MCP) servers, and neither can someone whom applicable law bars from it. Those who qualify sign in with a maintainer-approved method, possibly through software owned by a third party. They must respect import and export, privacy, intellectual property and local laws along with third-party rights, and they may not use the service, its servers or its data to promote illegal activity or breaches of others' rights or terms of service. These rules are the Access and Use Requirements of the official MCP Registry, which is in preview.